**When the design add-on isn't available yet**

Tomás leads UX at a logistics company where an administrator controls which add-ons employees can use. He wants help across his team's work, from reviewing screens to preparing specs for developers, but the add-on he heard about isn't available to him, and a competitor review is due this week.

What he is looking for is the Design plugin for Claude Cowork. It accelerates design workflows: critique, design system management, UX writing, accessibility audits, research synthesis and dev handoff, from exploration to pixel-perfect specs. Where it is available, he adds it.

His deadline doesn't depend on it. If an admin manages plugins and the Design plugin isn't available yet, Tomás can skip that step. The competitive heuristic audit prompt, which asks Claude to score competitor screens against Nielsen's ten heuristics plus the team's custom ones, works in Claude Cowork without the plugin.